**Q: Saved a network secret in my Claude Code cloud environment, but it's nowhere in the session's environment variables. Did it fail?**

Its absence is normal. A network secret is stored outside the session's VM, so the key doesn't show up among the session's environment variables. Anthropic's agent proxy adds it after a request leaves the VM.

To test it, start a cloud session in that environment and ask Claude to call the API, for instance with `curl`. If the secret lists `api.example.com`, you might write:

```text
Call api.example.com with curl and show me the response.
```

When the secret works, the API answers as though the key had been included in the request.